A git credential that depends on someone typing a password, entering an SSH passphrase, confirming a host or completing a sign-in dialog won't work for the built-in clone and fetch of a Claude Code self-hosted runner. The runner disables those prompts for its own git, and it doesn't carry the settings over into the session's environment. Username and password prompts are off through `GIT_TERMINAL_PROMPT=0`, Git Credential Manager's dialog through `GCM_INTERACTIVE=never`, and SSH prompts through `BatchMode=yes`, which is appended to any `GIT_SSH_COMMAND` you define. Self-hosted environments are a public beta for Team and Enterprise plans.